Identity engineer Samir already has his company's staff directory creating Claude Enterprise accounts automatically. Now employees' personal Claude accounts are about to be moved into the workspace. He wonders how a moved account finds its directory-created counterpart, and whether to switch on a second provisioning method as a safety net.

Domain claiming, the Enterprise-only feature that migrates personal Free, Pro and Max accounts on a verified domain, integrates with the existing SSO and provisioning setup. It requires either JIT (just-in-time) provisioning or SCIM. Samir's setup uses SCIM, and when SCIM is enabled, provisioned accounts are linked to migrated accounts by email match.

He should skip the safety net. SCIM and JIT provisioning shouldn't be enabled simultaneously, and SCIM takes precedence if both are active. SCIM alone satisfies the provisioning prerequisite for the claim.